**The decision is made, but nothing is written up**

Sometimes a Slack thread ends in agreement and the only thing left is the write-up: a doc, a reply to the customer, or a ticket. The request belongs in that same thread, and it should say which output is wanted. Posting `@Claude draft a reply I can send to the customer based on this discussion. Keep it under 150 words.` yields a sendable reply, and `@Claude turn this thread into a one-page decision doc: what we decided, the options we rejected, and why.` yields the record. Claude Tag handles both from the thread's content.